Wanting a friendlier tone from a pharmacy chain's store-hours bot, a developer reruns the script that builds the agent from scratch. The account now lists a dozen near-identical agents, and nobody knows which is live.

Claude Managed Agents (beta) expects a fixed order. Creating the agent is the required first step: call `POST /v1/agents` once with `model`, `system`, `tools`, `mcp_servers` and `skills`, then store `agent.id` and `agent.version`. Every run calls `POST /v1/sessions` with a reference to that agent.

For the tone change, update with `POST /v1/agents/{id}` and do not re-create. An update that changes the agent bumps its version. Running sessions keep their pinned version, and new sessions get the latest unless they pin with `{type: "agent", id, version}`. For an agent managed with `ant apply`, edit its file and re-run that command.